# Worked example: which Claude Code sessions get the mod guard

A company has four developers and, so far, no managed settings and no `managed-mcp.json` file on any machine. With no mod settings from the company, mods (plugins that run code inside Claude Code) are on. Each developer can load one with `--plugin-dir` or install a plugin containing one from a marketplace the company's plugin settings permit.

The open question is who gets `sec-default@builtin`, the built-in guard. This policy mod loads before any user-installed mod, can't be disabled by users, and logs as `cc-plugin-sec-default`. Its code is published under `mods/sec-default` in the `anthropics/claude-code` GitHub repository.

| Developer | Session runs on | Guard loads? |
|---|---|---|
| Ana | `/login` credentials, Team plan | Yes |
| Ben | An API key | No |
| Chen | Amazon Bedrock | No |
| Dara | Long-lived `CLAUDE_CODE_OAUTH_TOKEN`, with an Enterprise login stored | No |

Only Ana's session runs on a Team or Enterprise `/login`. Dara's token doesn't count as that login despite the stored credentials. Chen's answer would be the same on Google Cloud's Agent Platform or Microsoft Foundry.

The company then pushes managed settings to all four machines through MDM, with `allowManagedModsOnly` set on the guard. Managed settings on the machine satisfy the guard's other loading condition, so all four sessions now get it, and a `managed-mcp.json` file would have triggered loading too. Delivered by MDM or as a file, the option works the same on Bedrock, Agent Platform, and Foundry.

One result surprises the team. A mod the company had turned on for members on claude.ai is refused, because every mod that doesn't count as the organization's is handled as a user's. The company has no mod that counts as its own, so no installed mod runs its hooks. One that did count would run unchecked.